**When Add compute can't be selected in a CMEK organization**

A member wants Claude Science to use a server over SSH, but **Add compute** can't be selected. There is another way if three conditions hold: the organization uses customer-managed encryption keys (CMEK), **Chat and Cowork unified** is on, and it isn't a HIPAA organization. Claude can be asked in a new chat to use the machine over SSH once the member has added the connection and started a session on it. Both of those steps happen in the Claude desktop app's **Code** tab.